**I remember someone at Cyera arguing that banning AI at work just pushes people to use it elsewhere. Do I have that right?**

You do. Joe Tustin, Principal Technologist, Applied AI at the cybersecurity company Cyera, said in Anthropic's Cyera case study: "Saying no AI is not a strategy. You end up with people that use AI on their own, completely outside their company's network." The case study notes that Cyera's own customers showed the pattern, with employees who lacked an AI tool at work finding one anyway, without their security team's oversight. Tustin's advice followed from that: "If you're worried about shadow AI, you need to give them a sandbox environment to test in."